Full event histories become readable the moment someone receives the read-only role on Claude Models on Google Cloud (Anthropic managed). The exposure covers every session, and it includes event streams, session resources and threads in addition to past events. The cause is the IAM permission `sessions.get`, which authorizes all of those reads and is bundled into `roles/claude.viewer`. An administrator granting that role on a Google Cloud project is therefore granting access to session content too.